The `zodOutputFormat()` function handles the request side of structured outputs in the Claude TypeScript SDK: imported from `@anthropic-ai/sdk/helpers/zod`, it transforms a Zod schema into the value for `output_config.format`. The response side belongs to `client.messages.parse()`, which validates the JSON Claude sends back. You read `response.parsed_output`, already typed from the schema, and parse nothing by hand.

```typescript
import { z } from "zod";
import { zodOutputFormat } from "@anthropic-ai/sdk/helpers/zod";

const Review = z.object({ product: z.string(), recommended: z.boolean() });

const response = await client.messages.parse({
  model: "claude-opus-5-6",
  max_tokens: 1024,
  messages: [{ role: "user", content: "Extract: The X2 kettle is great, buy it." }],
  output_config: { format: zodOutputFormat(Review) }
});
```